Nothing lands on the main branch at Samira's company without a person deciding it should. Before she lets a tool draft security fixes, she needs to know whether it might change files, commit or push on its own.

It will not. The "Suggest patches" job in the Claude Security plugin for Claude Code turns a report's findings into patch files and stops there: it does not apply, commit or push anything. The patches wait in the report's `patches/` folder for Samira to review and apply when she chooses.

If she wants a patch applied, or turned into a pull request, she asks for it in her Claude Code session. Claude does that as a separate request that she can watch, distinct from the job that drafted the patch.